The `claim-chart` skill in Anthropic's claude-for-legal litigation-legal plugin lists the baseline elements of breach of fiduciary duty, from the Restatement and common law, as fiduciary duty, breach and damages. It calls Delaware's the most-developed body of fiduciary-duty law and points to *Aronson v. Lewis*, *Cede & Co. v. Technicolor* and *In re Trados*. Claude is told to default to the Delaware formulation for any matter involving a Delaware entity, regardless of forum.